**Why an audit of memory changes follows a pause**

Auditing memory changes belongs in the response to a misbehaving agent on a self-hosted Claude Managed Agents server, together with completing every step that stops the sandbox. The reason is a write path that outlasts the pause by as much as an hour, even once `status.type` shows `paused`. That path is the worker's token, which can go on making memory store writes during the period.